# Release checklist for a feature that uses per-message effort

Run through these checks before shipping code that changes effort mid-conversation on the Claude API. Per-message effort is a beta feature: a `system` message with empty `content` and an `output_config.effort` value sets the effort level for later turns.

- [ ] **The model is supported.** The supported IDs are `claude-fable-5-2`, `claude-mythos-5-2`, `claude-fable-5-1`, `claude-mythos-5-1`, `claude-opus-5-6`, `claude-opus-5-5`, `claude-opus-5`, `claude-sonnet-5-6`, `claude-sonnet-5-5` and `claude-haiku-5-5`. Claude Fable 5 is an example of a model without the feature.

- [ ] **The beta header is sent.** A request that contains the effort message but lacks `mid-conversation-output-config-2026-07-01` fails with a 400 error, `messages.N.output_config: Extra inputs are not permitted`. The number `N` is the index of the `system` message in `messages`.

- [ ] **Thinking is not turned off.** Claude Opus 5 and Claude Haiku 5.5 with `thinking: {"type": "disabled"}`, and Claude Sonnet 5.5 with `thinking: {"type": "between_tools"}`, return a 400 error saying that effort cannot change when thinking is disabled. Omit `thinking` (`Thinking` in C# and Go) or send `thinking: {"type": "adaptive"}`.

- [ ] **The message is appended and never relocated.** It goes after everything already sent and stays in that position on later requests. On models with preserved thinking, inserting it earlier, moving it or dropping it invalidates the thinking blocks after it, and `prefix_mismatch_behavior` controls what the API does with those blocks. Check any code that trims or reorders history.

- [ ] **Neighboring system messages are placed correctly.** When the effort message is adjacent to a `system` message that has content, the placement rules for mid-conversation system messages apply to both.